The `providers` folder of the Claude for Financial Advisors plugin governs inline reads in the pre-meeting skill as well as dispatched ones. An inline read is one Claude finishes itself after a subagent could not. Before the first call, the skill tells Claude to list this directory:

```
${CLAUDE_PLUGIN_ROOT}/providers/
```

If it holds a folder named for the system being read, Claude reads every file in that folder and follows it for the whole read, as the dispatched read would have.